A chess coaching app routes requests to different Claude models by subscription tier. Every tier must be able to reconsider after the engine tool returns an evaluation, so the developer needs an allowlist for the router.

The capability is interleaved thinking, meaning thinking between tool calls. These models support it:

| Family | Versions |
| --- | --- |
| Claude Fable | 5, 5.1, 5.2 |
| Claude Mythos | 5, 5.1, 5.2, Mythos Preview |
| Claude Opus | 4.6, 4.7, 4.8, 5, 5.5, 5.6 |
| Claude Sonnet | 4.6, 5, 5.5, 5.6 |
| Claude Haiku | 5.5 |

Claude Opus 4.5 and Claude Haiku 4.5 are supported as well, but only through the deprecated extended thinking and the beta `interleaved-thinking-2025-05-14`, so the router should treat those two separately. For the models in the table, the feature is part of adaptive thinking and on by default in the Messages API.